A cloud administrator at a media company keeps the team's Ed25519 signing key in Google KMS, so there is no key file on disk to read. The TXT record for the company domain was added to the apex a while ago, and she now has to log in so the team can publish its server to the official MCP Registry, which is in preview.

The `google-kms` subcommand of `mcp-publisher login dns` fits this case. It takes the domain and the full resource path of the key version instead of a private key:

```bash
MY_DOMAIN="example.com"
MY_PROJECT="myproject"
MY_KEYRING="mykeyring"
MY_KEY_NAME="mykey"

mcp-publisher login dns google-kms --domain="${MY_DOMAIN}" --resource="projects/${MY_PROJECT}/locations/global/keyRings/${MY_KEYRING}/cryptoKeys/${MY_KEY_NAME}/cryptoKeyVersions/1"
```

She runs it after the TXT record has propagated, which may take several minutes. The publisher tool signs through Application Default Credentials, enabled beforehand with `gcloud auth application-default login`.